**Q: How do I find the Claude Code commands in VS Code by name? Also, some of the shortcuts do nothing while I'm typing in a file.**

Most commands of the Claude Code VS Code extension run from the Command Palette. Open it with `Cmd+Shift+P` on Mac or `Ctrl+Shift+P` on Windows and Linux, then type "Claude Code".

As for the shortcuts, some require Claude to be focused, such as those for **Go to Previous Prompt** and **Go to Next Prompt**. From the editor, run the **Focus Input** command first. It moves focus to the prompt box, and then you press the shortcut.